A retried webhook delivery may be served by Modal from a different container than the original, so a record held in one container's memory cannot catch every duplicate. For that reason, filtering repeated deliveries is no more than best effort in Anthropic's demo for running managed-agent sessions in Modal Sandboxes. The filter keys on the event ID, with separate in-memory tracking for "handled" and "in flight". This is the delivery deduplication of the claude-quickstarts Modal self-hosted sandbox demo, in `managed-agents/self-hosted-sandboxes/modal`.